To have each new deck or design from Claude follow the same brand look, give Claude material that already shows it, such as codebases, slide decks, or other design references. Claude pulls the colors, typography, components, and layout patterns out of those assets and carries them into later designs and decks. The captured result is called a design system, which is available in beta on the Pro, Max, Team, and Enterprise plans.